**Q: If Claude thinks a job is risky, where does it tell me? I don't want my customer reading a list of worries, but I don't want them hidden from me either.**

In the chat with you. The gotchas file for the proposal-builder skill in Anthropic's Small Business plugin splits risk communication in two. The proposal carries assumptions in neutral, customer-appropriate language, while the chat message to the owner states the real worries bluntly. As the file puts it, "The owner needs the honest read; the customer needs the proposal." Mixing the two either alarms the customer or hides the risk from the owner. The mistake it warns against is softening a risk into the proposal's assumptions and saying nothing to you directly.